Anthropic's automated project security review (PSR) application was significantly enhanced by connecting it to an internal knowledge index. The index supplies deeper context across organization-wide policies, past decisions and related systems. Deputy CISO Jason Clinton wrote in his July 21, 2026 article that this one implementation saved the majority of the AppSec (application security) team's time. A Claude Code skill then let Claude fan out further and capture additional context wherever it lived.